A platform engineer at a logistics company runs several MCP servers on an internal network, and she wants Anthropic to be able to reach them. Her team already keeps its infrastructure in Terraform, so she would like the connection defined there too.

The Anthropic Terraform provider, which is in public beta, has a resource for this purpose: `anthropic_beta_tunnel`. It manages an MCP tunnel, which is what lets Anthropic reach MCP servers inside a private network.

Before she writes any configuration, she needs to check one condition. Tunnels work only for organizations that Anthropic has enabled. If her organization is enabled, she can declare the tunnel like this, with a label of her choosing:

```terraform
resource "anthropic_beta_tunnel" "example_beta_tunnel" {
  display_name = "Internal MCP servers"
}
```